**What happens if my MCP server includes tools in a sampling request but the connected client never said it handles them? Does it just ignore them?**

It must not ignore them. Under the Model Context Protocol proposal SEP-1577 (created 2025-09-30), tool use in sampling is fenced behind a new client capability, written `sampling { tools {} }`:

```typescript
interface ClientCapabilities {
  ...
  sampling?: {
    context?: object;
    tools?: object;
  };
}
```

When a request defines tools or `toolChoice` and `clientCapabilities.sampling.tools` is missing, `sampling/createMessage` MUST throw an error. Support for plain sampling therefore doesn't imply support for tools, and your server should look for `sampling.tools` before sending either param. SEP-1577 preserves the design as accepted, and the current MCP specification is the authority.